**Why a listed cron job never shows a next run before the listing (TypeScript Agent SDK)**

When a scheduled job's time has passed without a run, the job listing in the Claude TypeScript Agent SDK reports the time of the listing call, so the next-run value never precedes the call. That value is in epoch milliseconds, with jitter (the offset added to a run's timing) counted in. It needs both SDK v0.3.299 or later and Claude Code v2.1.299 or later. The field is `nextFireAt`, found on jobs returned by `CronList`.

```typescript
function printNextRuns(output: { jobs: { id: string; nextFireAt?: number }[] }) {
  for (const job of output.jobs) {
    if (job.nextFireAt !== undefined) console.log(job.id, new Date(job.nextFireAt));
  }
}
```